**Q: how does Claude kill a background job in the Python Agent SDK? what does the tool input look like?**

It calls the built-in `TaskStop` tool, which stops a background task. The field to use is `task_id`, typed `str | None`, holding the ID of the task to stop. The input schema also has `shell_id`, but that field is deprecated and `task_id` replaces it, so code that inspects `TaskStop` calls should read `task_id`. The full input shape is:

```python
{
    "task_id": str | None,   # ID of the background task to stop
    "shell_id": str | None,  # Deprecated: use task_id instead
}
```